**Invitations sent by someone who has since left**

A project manager at an architecture firm on a Claude Team plan resigned last week. Before leaving, she had invited four contractors to a site tracker that a colleague built in Claude. Two can still open it, and the other two say their invitations no longer work.

Both outcomes follow the rules for email invitations to Claude artifacts (beta on Pro, Max, Ultra, Team, and Enterprise plans). When the sender leaves the organization or loses edit access, that person's pending invitations stop working. People who already accepted keep access until someone removes them.

The artifact's owner, or on Team and Enterprise plans anyone who can edit it, can invite the two remaining contractors from the Share menu. The owner should also review who appears under Guests and remove anyone who no longer belongs. Deleting the artifact would end access for everyone invited.